**`GET /v1/compliance/apps/sessions/local/{local_session_id}`**

This endpoint of the Claude Compliance API, named "Retrieve a local session," returns one local session. The session is identified by the `local_session_id` path parameter, and the HTTP method is GET.

```
GET /v1/compliance/apps/sessions/local/{local_session_id}
```

It sits between two related endpoints. `GET /v1/compliance/apps/sessions/local` lists local sessions across the organizations the key may read, and the same single-session path with `/messages` appended reads that session's transcript.